# How to Register an MCP App Tool with zod (TypeScript)

This procedure adds an app tool, an action that Claude can use to change what an open MCP App shows, by calling `app.registerTool` from the MCP Apps SDK. It suits you if you would rather describe tool inputs with a schema library than write JSON Schema. Not every organization or conversation has app tools.

1. Use `@modelcontextprotocol/ext-apps` 1.7.0 or later.
2. Pick a schema library that implements Standard Schema with JSON Schema output. zod qualifies from 4.2 onward.
3. Add `<ul id="items"></ul>` to the HTML of the view (the rendered instance of your UI in Claude).
4. In the view's script, make one `app.registerTool` call per tool, placed ahead of `app.connect()` so that the view declares the `tools` capability on connecting.
5. Bundle the script. It imports both packages by name, and a browser cannot resolve those names.

```ts
import { App } from "@modelcontextprotocol/ext-apps";
import { z } from "zod";

const app = new App({ name: "Shopping list", version: "1.0.0" });

app.registerTool(
  "add_item",
  {
    title: "Add item",
    description: "Add an item to the shopping list that is open in this view.",
    inputSchema: z.object({ name: z.string().describe("The item to add") })
  },
  async ({ name }) => {
    const item = document.createElement("li");
    item.textContent = name;
    document.querySelector("#items")?.append(item);
    return { content: [{ type: "text", text: "Added " + name + "." }] };
  }
);

await app.connect();
```

If your view loads the SDK from a CDN, skip this route and register through the `onlisttools` and `oncalltool` handlers.